**Review comments on a PHP client factory after the move to SDK v1**

This factory builds the Claude client for an application that calls the API through a gateway. It was submitted unchanged with the upgrade to v1 of the Anthropic PHP SDK, which uses API version `2026-10-21`.

```php
use Anthropic\Client;

function gatewayClient(string $key, string $token): Client {
    return new Client(apiKey: $key, authToken: $token);
}

function defaultClient(): Client {
    return new Client();
}
```

**Comment 1, `gatewayClient`.** This line now throws `\InvalidArgumentException` with the message "Pass at most one of `apiKey`, `authToken`, or `credentials`. Received `apiKey`, `authToken`." Earlier releases accepted it and sent the key as `X-Api-Key` and the token as `Authorization`. Passing `''` for one argument does not avoid the exception, since only `null` counts as not passed.

**Comment 2, a tempting wrong fix.** Dropping `apiKey` and relying on `ANTHROPIC_API_KEY` will not get the key onto the request. Once a credential is passed, the client ignores the environment and any profile on disk, so `new Client(authToken: $token)` sends just the token. The environment's key travelled along with it only in earlier versions.

**Comment 3, the supported fix.** Keep `authToken` for the gateway token and add the `X-Api-Key` header in a middleware. Also confirm that the gateway strips its `Authorization` header before forwarding, because the Claude API expects a single credential on each request.

**Comment 4, `defaultClient`.** This constructor can now fail. If neither `ANTHROPIC_API_KEY` nor `ANTHROPIC_AUTH_TOKEN` is set and `ANTHROPIC_PROFILE` names a profile that is missing or invalid, `new Client()` throws `Anthropic\Core\Exceptions\AnthropicException`. Previous releases skipped a bad profile and kept looking. Check the value of that variable on each host before merging.